Work that runs on cloud infrastructure rather than a user's machine, in what is called a Claude Code cloud session, normally does not show up in Anthropic's Compliance API. It becomes retrievable only when the session is part of a project in the new projects experience, and then it comes from the remote session endpoints. Two other kinds of Claude Code usage are also left out: anything run through a cloud platform, whichever one it is, and anything authenticated with a Claude Console Developer API key.